**Q: With a large number of config options, how does Claude Security's audit avoid a combinatorial explosion?**

It doesn't try the combinations one by one. The space of combinations over N options is exponential, so the Configuration Interaction Audit in the Claude Security plugin for Claude Code tells Claude never to enumerate option tuples. Candidate combinations come from the code instead, from two places: the guard conditions at security enforcement points (the code locations where a security check actually executes), and the spots where option values meet. The reasoning is that joint effects arise where the code connects option values. Working this way makes the analysis linear in enforcement points and code connections rather than exponential in option count.